With a client demo two days away, a solo web developer named Ingrid ran out of usage on her Claude Pro plan while Claude Code was helping her rework a large repository. She needs to decide how to keep going.

Pro, Max, and Ultra subscribers who reach their limits share three options:

- Enable usage credits, which keep Claude working with the plan after a limit is reached.
- Switch to a Claude Console account and purchase API usage credits, which suits intensive coding sprints and is billed at standard API rates.
- Wait until the usage limits reset.

Upgrading is a further route on two plans. A Pro user like Ingrid who consistently hits limits and needs more capacity for larger repositories can consider Max. A Max user who consistently hits limits can consider Ultra.